**Where does an authorization server normally publish its metadata? I'm told I need it before tunneling OAuth for Claude Enterprise.**

Look at one of two paths on the authorization server (your identity provider), where the metadata usually lives:

```
/.well-known/oauth-authorization-server
/.well-known/openid-configuration
```

That document is one of three prerequisites for OAuth sign-in through a Claude Enterprise MCP tunnel. The second is a tunnel that is already running, set up with Helm or Docker Compose, with a route to the MCP server and a configuration that you're able to edit. The third is a person: someone with the Owner or Primary Owner role has to add the MCP server's connector.